**Custom visuals in Claude: an introduction**

Custom visuals are diagrams, charts and interactive visuals that Claude generates directly in a conversation. When a visual would explain something better than text, Claude builds one from scratch, shapes it to the specific question and renders it inline as part of its response.

A custom visual is not a photo or an illustration. Claude constructs it with HTML, the same building blocks that make up web pages. For that reason, the result is interactive and specific to what was asked instead of being a static image. After a visual appears, the user can click its buttons, adjust its sliders and expand it to full screen.

There is no setting to enable. Claude judges from the request whether a visual would help and produces one on its own initiative. A user who wants one can also ask outright, with wording such as:

- "draw this as a diagram"
- "show me how this changes over time"
- "chart this data"

The feature is currently in beta. It is available to all Claude users on web and desktop, and it works in both chat and Cowork. The mobile apps are the exception: custom visuals do not render on Claude for iOS or Claude for Android, so a person who wants to see or use one needs Claude on the web or the desktop app.